A pull request at a bike-sharing company moves its repair-triage agent from the older team format to the newer one and switches on large background jobs. The author left the agent's instructions for a follow-up ticket. A reviewer asks for them in the same change.

The reviewer is right. In Claude Managed Agents (beta), an agent with dynamic workflows starts a workflow run (many agents working in phases in the background) when its `system` prompt says the task calls for one. When an agent moves from `coordinator` to `multiagent_20261001` with `workflows: {"type": "enabled"}`, the `system` prompt line that says when to start a run belongs in the same `agents.update()` call as the new `multiagent` block. In Python, the value could be:

```python
system = ("You triage bike repair reports. "
          "For a backlog of many reports, start a workflow run that reviews them in parallel.")
```

Every agent in a run uses tokens, so sessions also need a budget.